Priya maintains a nightly job that runs Claude Code without anyone at the keyboard. When a result looks odd, she can't tell which model answered or which plugins were active, so she has been pasting her configuration into the log by hand.

Claude Code already reports this. Run non-interactively with `claude -p` and `--output-format stream-json`, it prints one JSON event per line. The `system/init` event holds the session metadata, including the model, tools, MCP servers, and loaded plugins.

```bash
claude -p "Explain recursion" --output-format stream-json --verbose --include-partial-messages
```

Priya can save that one event with each log. She should look for it rather than always taking line one: `system/init` comes first in the stream unless startup events precede it, namely `plugin_install` events or the events of a running `SessionStart` or `Setup` hook.